A hot sauce maker is planning two videos: one where a presenter simply chats to the camera, and one where she holds the bottle with its label visible. He wants to know how sharp the edited stills must be and what they cost.

QuickDesign's UGC video pipeline (quickdesign plugin in anthropics/claude-plugins-community) has a resolution rule for reference-image edits made with nano-banana-2. The default is `--resolution 2K` for talking-head, selfie or lifestyle videos, where the person is the focal point. The pipeline says 1K leaves Seedance 2.0, the video model, no headroom for clean 1080p output. `--resolution 4K` applies when the video integrates a product whose label, texture or detail matters.

Each edit costs about 12 credits at 1K, 24 at 2K and 48 at 4K. His chat video uses 2K edits at roughly 24 credits each, and the bottle video uses 4K edits at roughly 48.